Picture a tutoring app that makes one Claude API call per student question and wants each call checked against the last for changes that break the prompt cache. The app saves the `id` of every response and sends it with the next call as `previous_message_id`, inside the `diagnostics` object. For the student's first question there is no saved `id`, so the call carries `"diagnostics": {"previous_message_id": null}`, which opts in without a comparison. Linking calls this way is how cache diagnostics is used.